Two reference groups call for 10-20 entries each: similar clinical trials and background literature. Three call for 5-10 each: FDA guidance documents, regulatory references, and device-specific references, the last of which is included only when the intervention is a device. The smallest group, intervention documentation, takes 2-5 entries. Together these make up the six categories of Section 11, References, as laid out in Step 4 (`04-protocol-operations.md`) of the clinical trial protocol skill in Anthropic's life-sciences GitHub repository.